**Decision Guide: Does Your Work in Civic IQ Call for a Paid Plan?**

Civic IQ brings US state and local government sales data into Claude. Every user needs a Civic IQ account, and the free plan can be had with no credit card. The questions below show when that plan is enough.

**Do you need to know whom an agency pays?** Civic IQ's vendor spend data shows which vendors agencies pay, and for what, line by line. Vendor spend belongs to the paid plans.

**Are you researching existing agreements?** Civic IQ can search public contracts and purchase orders. Contracts are listed among the paid-plan features.

**Is your work organized around a place?** A search for government agencies near a location is available, and this nearby-agencies feature is paid as well.

**Have you saved digest workspaces in Civic IQ?** It can retrieve signals from those saved workspaces. Digest workspaces also come with paid plans.

**Should new results come to you?** Civic IQ can save a search as an alert and send new results by email daily or weekly. Alerts require a paid plan.

If the answer to all five is no, the free plan may cover your work. It includes RFP search for solicitations, signal search for projects discussed in public council and board meetings, and limited contact lookups for decision-makers at an agency.